**Questions and answers: reading a design-critique report**

*What shape does the report take?*
The design-critique skill in Anthropic's Design plugin defines a Markdown output template with seven sections: Overall Impression, Usability, Visual Hierarchy, Consistency, Accessibility, What Works Well and Priority Recommendations. Overall Impression is a first reaction of 1-2 sentences.

*Which questions stand behind the Usability section?*
The skill's framework asks four. Can the user accomplish their goal? Is the navigation intuitive? Are interactive elements obvious? Are there unnecessary steps?

*How are usability findings presented?*
They appear in a table with the columns Finding, Severity and Recommendation. Severity has three levels, each marked with a colored circle: Critical is red, Moderate is yellow and Minor is green.

*Is the Consistency section laid out the same way?*
It is also a table, but its columns are Element, Issue and Recommendation, with no severity column.

*What does the Visual Hierarchy check look for?*
The framework asks whether a clear reading order exists, whether the right elements are emphasized, whether whitespace is used effectively, and whether typography creates the right hierarchy. In the template, this section is a list with entries for what draws the eye first, reading flow and emphasis.

*Where does the report say what to change first?*
Priority Recommendations, the last section, ranks three changes and explains why and how for each:

```markdown
### Priority Recommendations
1. **[Most impactful change]** — [Why and how]
2. **[Second priority]** — [Why and how]
3. **[Third priority]** — [Why and how]
```